**Provider and version support for `groups` in the Claude apps gateway**

The `groups` key, which limits a Claude apps gateway upstream (a destination for inference requests) to developers in the listed identity provider groups, is accepted on every provider. An upstream can carry it whether it points to Anthropic, Amazon Bedrock, Google Cloud's Agent Platform, Microsoft Foundry or another supported provider. The one requirement is the version: Claude Code v2.1.314 or later must be running on every replica of the gateway.